Which Opus versions can return JSON that matches a schema chosen by the developer? Three 5-series IDs can: `claude-opus-5-6`, `claude-opus-5-5` and `claude-opus-5`. Four 4-series IDs can too: `claude-opus-4-8`, `claude-opus-4-7`, `claude-opus-4-6` and the dated `claude-opus-4-5-20251101`. The total is seven Opus models, and the Claude Platform feature that they all support for this purpose is structured outputs, whose status is stable.